**Half-open ranges: the arithmetic of Claude API citations**

A range is half-open when it includes its start and excludes its end. Every location range in a Claude API citation works this way, and only the starting count differs by document type. Character indices, used for plain text, begin at 0. Content block indices, used for custom content documents, also begin at 0 and refer to the `content` list you supplied. Page numbers, used for PDFs, begin at 1. A PDF range from 3 to 5 thus covers pages 3 and 4, and a block range from 0 to 1 covers only the first block.

Consider a plain text document titled "My Document" and a prompt to `claude-opus-5-6` asking for `grass_color` and `sky_color`, one cited line each. A sample response holds four text blocks. Two are uncited labels, "grass_color: " and "\nsky_color: ". The other two are values with a `char_location` citation each: "green" has `start_char_index` 0 and `end_char_index` 20, and "blue" runs from 20 to 36. Python slices are half-open too, so the numbers need no adjustment:

```python
data = "The grass is green. The sky is blue."
data[0:20]   # "The grass is green. "
data[20:36]  # "The sky is blue."
```

The first slice keeps its trailing space, exactly like that citation's `cited_text`. Index 20 ends one range and starts the next without overlap.

A range means nothing until you know which document it belongs to. Both citations above carry `document_index` 0 and `document_title` "My Document". The index is a 0-based position among all document content blocks in the request, counted across every message. If the first user message holds two documents and a later message adds a third, the third is index 2, not index 0.